# Worked example: finding the rate at which p99 passes 250 ms

A team wants to know how many calls per second the `search` tool on its MCP server can take before p99 latency goes above 250 ms. The MCP Inspector CLI can find this in one load run:

```bash
mcp-inspector --cli <server> --method tools/call --tool-name search \
  --tool-arg query=mcp --load --load-ramp 50:500:120 --load-step-duration 10 \
  --load-step-by rate --load-concurrency 200 --load-max-p99 250 --load-stop-on-breach
```

**The staircase.** `--load-ramp <from>:<to>:<sec>` builds `sec / --load-step-duration` stages, so 120 seconds in 10-second stairs gives 12. Their levels are spaced evenly from 50 to 500, and both ends are included. The ramp climbs in stairs, not continuously, so that each level lasts long enough to measure and gets a row of its own.

**The unit.** With `--load-step-by rate`, a level means calls started per second over a fixed pool of `--load-concurrency` workers, 200 here. The stages own the rate, so `--load-rate` would be refused. Under the default, `concurrency`, the same numbers would mean calls in flight, and `--load-concurrency` would be the refused flag.

**The limit.** `--load-max-p99 250` is a threshold: a p99 above 250 ms for the successful calls makes the run exit `10` with envelope code `load_p99_exceeded`. In a staged run each stage is judged separately, and the message names the first stage that breached.

**The stop.** `--load-stop-on-breach` requires a threshold. It ends the run at the first breaching stage and sets `stoppedEarly.reason` to `threshold_breached`. If the team drops the flag, a breach no longer cuts the staircase short, and the run still exits `10` when any stage breached. Any other early stop ends the whole run in both cases.